**What a user sees when an MCP server asks for input**

Before answering a server's question, a user should be able to tell who is asking, for what reason, and what will be done with the answer. Model Context Protocol (MCP) clients supply that context when they show the prompt. Two parts of the server's request share the work: a message that states the purpose, and a schema that gives the input its structure and validation rules. In a form mode request these are the `message` and `requestedSchema` fields of `elicitation/create`, the method of MCP's elicitation feature in protocol version `2026-07-28`.